**Worked example: reading a clinical-note-extract review table**

Anthropic's clinical-note-extract skill, in the healthcare plugin of the anthropics/healthcare GitHub repository, illustrates its review output with this sample table:

| variable | value | assertion | span | status |
|---|---|---|---|---|
| fev1_percent_predicted | 47 % | — | "FEV1 47% of predicted" | ✓ |
| home_o2 | true | present | "on 2L home O2" | ✓ |
| dlco_percent_predicted | *(null)* | — | — | not mentioned |
| primary_dx_icd10 | J44.1 | — | "COPD with acute exacerbation" | ✓ validated |
| smoking_status | *(null)* | — | "tob: [REDACTED]" | redacted |

Every schema variable occupies one row, listed in schema order, under the five columns shown. A span is a verbatim quote from the clinical note.

The first two rows carry a plain `✓`, so those fields are populated. J44.1 carries `✓ validated`, which means the code was confirmed via MCP (Model Context Protocol). Had MCP been unavailable or returned no match, that code-typed field would read `⚠ unvalidated`. An out-of-bounds number would read `⚠ range`.

Two rows are null, and the status states why. The not-mentioned field has no span, whereas the redacted field keeps the span in which the redaction marker appears. A third null status, `unclear`, does not occur in the sample.

Under the table, the skill tells Claude to write a completeness line that counts fields requested, populated and null, with nulls split by reason. The skill's own example is "12 requested · 9 populated · 3 null (2 not mentioned, 1 redacted)". Applying that form to the five rows above gives "5 requested · 3 populated · 2 null (1 not mentioned, 1 redacted)".